**Tokenizers in Claude Sonnet 5, Opus 5, and Haiku 4.5**

Claude Sonnet 5 and Claude Opus 5 use a newer tokenizer, the part of a model that splits text into tokens. It produces approximately 30% more tokens for the same text than the previous tokenizer, which is the one Claude Haiku 4.5 uses. Because Claude API billing is by the token, read each model's actual counts from the `usage` block in its Messages API response when comparing costs among these three models.